**Q: What stays the same across the three science worksheets from k12-lesson-differentiation, and is there teacher material on them I'd need to strip out?**

Anthropic's `k12-lesson-differentiation` skill specifies three science worksheets, with the ids `worksheet_group_a`, `worksheet_group_b` and `worksheet_group_c`, and allows no teacher notes, look-fors or rationale on any of them. Four elements are pulled from `shared` content so that they are identical across tiers by construction: the vocabulary, the CER (Claim, Evidence, Reasoning) sentence supports, the "If you finish early" anchor task and the reflective prompt. That prompt asks students, "What are you still wondering about?" In the template, these pulls look like `from_shared: vocabulary`, `from_shared: anchor_activity` and `from_shared: reflect_prompt`.